The Evals section of the `PLAN.md` template in Anthropic's single-agent-loop-kit is filled in during step 1, the step that ends with the main eval agreed and the baseline measured. It opens with a table:

```markdown
| Eval | What it measures | What to do with it |
```

After the table come fields for the main metric, for gaps noticed, and for chains with no task. That last list is taken from the script `chain_coverage.py`.